**Q: I'm building my own agent flow modeled on `/claude-api latency-optimize`. I print "OK to spend money on timing runs?" and then call `AskUserQuestion`. Nobody ever answers the spend question. What's wrong?**

The order is the problem. A spend request printed ahead of an `AskUserQuestion` call never gets a reply. `/claude-api latency-optimize`, the workflow for cutting the time a Claude API task takes, handles this by sequencing. It reports its findings, makes the multiple-choice call about restrictions (cost per task, quality, metric, percentile), and waits for the answers. Only then does it ask for approval of billed measurement, with a price worked out from what the user picked. That request is the last thing in the turn, so the user's next message answers it.